Before you turn a local multiagent experiment into something more, check where the model's shell commands run. In Claude's Python orchestration mode example, `orchestration_mode.py`, they run on your computer itself: the bash tool takes what the model wrote and executes it on the host. No isolation layer stands between the command and your system. That arrangement is acceptable only while you are experimenting locally. The missing piece is a sandbox, and it should be in place before the code is adapted for any other use.